Whenever Hana asks an AI about troubleshooting her assay, the reply reads like a textbook summary that could apply to any lab. She pastes in background notes, gets a better answer, and then has to paste them again the next day.

The Claude Academy course AI Fluency for Scientists (beta) explains the pattern: AIs tend to give generic answers unless they have context about your work. Its section "Give AI the context and goals it needs" addresses both halves of Hana's problem. It shows what an AI needs to know to be helpful, and how to make that context persist between sessions.

By the end of that section she would have an AI that already knows her research, methods and goals, along with five experiments to try with it.